**Q: I need `ant` to talk to a different API address, and I'd like to confirm where the call really went. Possible?**

Yes, with two global flags of `ant`, the Claude API's CLI. `--base-url` overrides the API base URL. `--debug` prints the full HTTP request and the full HTTP response, and it writes them to stderr:

```bash
ant models list --base-url "$BASE_URL" --debug --format jsonl 2> trace.log
```

Since the trace goes to stderr, the redirect above collects it in `trace.log` while the model list still arrives on stdout.

One exception applies to the address override. For Claude Models on Google Cloud (Anthropic managed), the `--google-cloud-*` flags are used instead of `--base-url` and `--workspace-id`, and that group includes `--google-cloud-base-url`.